**I've been told the Zoho Sign connector for Claude only reads data, so it can show me documents but can't actually send anything out for signature. Is that right?**

That's mistaken. The Claude marketplace listing for the Zoho Sign MCP connector says it can create, send, track and manage signature requests, documents and templates. Sending is named explicitly, alongside creating, so the connector is described as taking action in Zoho Sign and not only viewing what is there. The listing pairs those four verbs with three kinds of object: signature requests, documents and templates.